**Scenario: auditing CAs across four deployments of one MCP tunnel**

A Claude Enterprise team has one MCP tunnel with two Helm installs in the same Kubernetes cluster, a stopped Docker Compose install, and a new Docker Compose install that later gained an added host. The new install used the **Setup token** option, in which the setup component creates a certificate authority (CA) and adds it through the tunnel certificate API, which is in beta.

Once setup logs `init completed successfully`, the token has no further job, since neither the running install nor its renewals use it. Whoever holds it can still add or revoke a CA until it expires or is revoked, so an Owner revokes it immediately under **Setup tokens** on the tunnel's page in claude.ai.

Revocation leaves any CA that the token added in place, so the engineer collects fingerprints:

- **Both Helm installs:** each is printed separately, with its own name and cluster context, although they share a cluster.
- **The stopped install:** it counts too, and is printed from its own deployment directory.
- **The new install:** it is printed from its deployment directory, and the added host uses this same CA.

The Owner compares the list with **Certificates**. A forward proxy's CA isn't expected there.

Suppose one listed CA matches nothing and nobody can explain it. The engineer and Owner follow the procedure for revoking an unused certificate, which begins by ruling out an old CA that an install still serves. If that check doesn't explain it, the team also runs the response for a compromised MCP tunnel, even when the Owner has revoked the CA.